A developer making a language-practice app wonders whether the microphone should be connected at the moment a learner enters a call, and which details the join request must carry.

The Zoom plugin's `video-sdk/windows` skill answers with its quick start for the Zoom Video SDK for Windows. The join details go in a `ZoomVideoSDKSessionContext`, which holds a session name, a user name and a JWT token. The skill marks it important to set `audioOption.connect = false` and connect audio only after joining.

```cpp
ZoomVideoSDKSessionContext session_context;
session_context.sessionName = L"my-session";
session_context.userName = L"Windows User";
session_context.token = L"your-jwt-token";
session_context.videoOption.localVideoOn = false;
session_context.audioOption.connect = false;  // Connect audio after join
session_context.audioOption.mute = true;
```

The example also starts with local video off and audio muted. She passes this context to `joinSession(session_context)` and handles audio afterward.